`runc` sandboxes in self-hosted Claude Managed Agents place two demands on the Kubernetes infrastructure. First, the cluster has to be outside Google Kubernetes Engine (GKE), and it must satisfy the requirements that apply to other clusters, with the sandboxed runtime as the one exception. Second, the nodes that host sandboxes must be dedicated to them and carry no other workloads. `runc` is the standard container runtime, and agents' commands share the node's kernel under it.